Looking for a separate setup image in a Claude Enterprise MCP tunnel release turns up nothing, because the setup component shares an image with `mcp-proxy`, the stack's own proxy. The shared image is called `tunnel-gateway`. The second and last image is `tunnel-client`. So when you add a forward proxy's certificate authority (CA) to the stack's images, you have at most these two to build.